**Blocking Code Mode when users can reach a cloud provider**

For an organization whose Claude Code users can connect through a cloud provider such as Amazon Bedrock, the block on experimental Code Mode should travel by MDM or a managed settings file:

```json
{
  "env": {
    "CLAUDE_CODE_EXPERIMENTAL_CODE_MODE": "0"
  }
}
```

Server-managed settings alone leave a gap. They may never reach someone who has put a provider variable in their shell or user settings, so that person can still start Code Mode and have Claude make tool calls from JavaScript. An example of such a variable is `CLAUDE_CODE_USE_BEDROCK`.